Forty of the bulk requests that a used-car marketplace sent for listing summaries came back as failures, and the log says only "error". The developer needs to know which ones deserve another attempt and which are broken.

For a Message Batches API result of type `"errored"`, the Anthropic Python SDK places the API error two levels down, at `result.result.error.error`. Its `type` settles the question. The value `"invalid_request_error"` marks a validation error, so the request must be corrected before it is sent again. Any other value is a server error, which is safe to retry.

```python
fix, retry = [], []
for result in client.messages.batches.results(message_batch.id):
    if result.result.type == "errored":
        api_error = result.result.error.error
        if api_error.type == "invalid_request_error":
            fix.append(result.custom_id)
        else:
            retry.append(result.custom_id)
```

The `retry` list can be resubmitted unchanged, while `fix` goes to the developer.